**ChatGPT's MCP extension support for skills and events**

ChatGPT is listed as a host application in the community-maintained Extension Support Matrix for the Model Context Protocol (MCP). It has partial support for Skills over MCP, the extension for discovering skills and reading their instructions and supporting files. For the Events extension, which delivers subscribed upstream events by poll, push or webhook, ChatGPT supports webhook only. Most Events implementations in the matrix predate SEP-3415 reaching Final and track the draft specification.